A publishing assistant formatting an earnings summary is unsure whether the gap between actual and expected margin should be written as a percentage or in some other unit. The Step 3 summary template in the earnings-analysis skill, from the earnings-reviewer plugin of Anthropic's financial-services repository, sets the unit for each line in its Beat/(Miss) column:

```
                    Reported    Our Est    Consensus    Beat/(Miss)
Revenue             $X,XXX      $X,XXX     $X,XXX       $XX (X%)
Gross Margin        XX.X%       XX.X%      XX.X%        XXbps
EBITDA              $XXX        $XXX       $XXX         $XX (X%)
Operating Profit    $XXX        $XXX       $XXX         $XX (X%)
EPS (Adjusted)      $X.XX       $X.XX      $X.XX        $X.XX
EPS (GAAP)          $X.XX       $X.XX      $X.XX        $X.XX
```

Revenue, EBITDA and operating profit show the difference in dollars with a percentage in parentheses. Gross margin shows it in basis points (bps). Adjusted and GAAP earnings per share show it in dollars per share, with no percentage.